**Worked example: a small fix at small cost in Claude Code**

Priya wants the login function in her project to reject bad input. Her first draft of the prompt reads "improve this codebase." A vague request like that triggers broad scanning, so she rewrites it:

```text
add input validation to the login function in auth.ts
```

Naming the function and the file lets Claude do the job with minimal file reads.

Next she considers extended thinking. Claude Code enables it by default because it markedly helps with complex planning and reasoning, but thinking tokens are charged as output tokens, and the default budget can be tens of thousands of tokens per request depending on the model. Her task is simple, so she runs `/effort` and picks a lower effort level; the same adjustment is available in `/model`. She could look at disabling thinking in `/config`, though only some models and providers allow that.

She then extends the prompt with test cases and the output she expects for each. These verification targets, like a pasted screenshot, let Claude check its own work and catch mistakes before she has to request fixes. She asks for one file at a time, tested before the next begins, so problems appear early.

Partway through, Claude starts restructuring code she did not want touched. She presses Escape, which stops it at once. A double tap of Escape, equivalent here to `/rewind`, takes the conversation and the code back to a previous checkpoint, and she continues from there with a clearer instruction.